**Q: We run an agency with many client projects, and each one wraps up at a different time. How should we lay out memory for our Claude Managed Agents setup?**

Keep one agent configuration and create a memory store for each project. In Claude Managed Agents, memory stores (beta) are attached per session through the `resources` array, so the same agent can work for any project, team or end user depending on which store you attach.

Separate stores also cover your timing problem. Memory with its own lifecycle fits well in its own store: a project's store can outlive any single session, and you can archive it on its own schedule when that project closes. Pick the store at session creation, because it can't be changed on a running session.